A fitness app's developer has an agent run a long end-to-end test pass. The agent starts a local development server in the background, caches fixtures in `/tmp`, and writes reports to `/workspace`. After about an hour, tests begin failing because the server is gone and the fixtures are missing, though the reports remain.

The session crossed the 1-hour limit of self-hosted Claude Managed Agents on Kubernetes and Docker Compose, where a sandbox stops after about 1 hour and the turn continues in a new one. Only some work carries over:

- Files in `/workspace` are kept, including any that the interrupted tool call left.
- Files in `/tmp` are lost.
- Unsaved changes to memory stores are lost.
- Background commands are not restarted.

The developer can instruct the agent to keep fixtures in `/workspace` and to check that the server is running, starting it again when it isn't.